**Can my MCP server stream progress or log messages for a task over the subscription the client already has open?**

No. The MCP Tasks Extension (SEP-2663, created 2026-04-27) says `notifications/progress` and `notifications/message` MUST NOT be sent on the `subscriptions/listen` stream for a task. The limit reaches beyond that stream, too: SEP-2663 doesn't support either notification on tasks in general. What a server may push for a task is `notifications/tasks`, a status notification carrying the whole task object, and clients can also read status by polling `tasks/get`. SEP-2663 is Final and preserved as a record of the accepted design, so consult the current MCP specification and its changelog for any changes made after finalization.